# How to start another session after closing your `ant` terminal

Use these steps when the self-hosted Claude Managed Agents Compose stack, a development setup, is still running and an agent named `Quickstart agent` already exists, but your shell variables are gone.

**1. Restore the connection.** Open a terminal in the stack's `compose` directory, separate from the one used for `docker compose`. Without these two variables, the `ant` CLI calls the hosted service:

```bash
export ANTHROPIC_BASE_URL=http://127.0.0.1:8400
export ANTHROPIC_API_KEY=$(grep '^CMA_SERVER__API_KEY=' .env | cut -d= -f2)
```

The second line takes the value of `CMA_SERVER__API_KEY` from `.env`. That is the server API key, not your Claude API key. Running `docker compose up` in this terminal would pass both variables to the server and make it call itself instead of the Claude API.

**2. Recover the IDs by name.** Adding `--format raw`, a `--transform` filter on `name` and `--raw-output` to a list command returns the ID of the match. The environment name `compose-sandbox` is chosen by the stack.

```bash
AGENT_ID=$(ant beta:agents list --format raw \
  --transform 'data.#(name=="Quickstart agent").id' --raw-output)
ENVIRONMENT_ID=$(ant beta:environments list --format raw \
  --transform 'data.#(name=="compose-sandbox").id' --raw-output)
```

**3. Create the session and keep its ID.** The command takes the agent through `--agent` and the environment through `--environment-id`, and `--transform id` reduces its output to the session's ID.

```bash
SESSION_ID=$(ant beta:sessions create --agent "$AGENT_ID" \
  --environment-id "$ENVIRONMENT_ID" --transform id --raw-output)
```

**4. Chat with the agent.** This opens a chat view and needs an interactive terminal:

```bash
ant beta:sessions connect "$SESSION_ID"
```